**Attach error codes for an EFS bucket, listed**

`error.details.error_code` is the field to check when the Claude Admin API refuses to attach a Google Cloud Storage bucket to a workspace under Enterprise Frontier Safeguards (EFS, beta). These seven codes can appear:

* `storage_verification_failed`
* `human_review_on_with_external_storage`
* `approval_required`
* `baa_confirmation_required`
* `workspace_policy_violation`
* `storage_not_attachable`
* `storage_profile_mismatch`

A request failing with one of them changes nothing, unless its `message` lists changes that were saved.